# Lesson Plan: A One-Day Claude Platform Workshop

**Audience:** developers who have never called the Claude API.

**Morning, block 1: the first call.** Each attendee creates a Claude Console account, installs the `ant` command-line tool and signs in:

```bash
curl -fsSL https://platform.claude.com/install/ant.sh | sh
ant auth login
```

The curl installer works on macOS, Linux and Windows Subsystem for Linux (WSL). Attendees who sign in inside WSL must run their code there too, so that it finds the sign-in. The block ends when everyone has sent Claude one question and read the answer.

**Morning, block 2: the Messages API.** This block comes directly after the first call because its patterns turn up in every Claude integration, whatever the attendee builds later. Cover the three core patterns named here and mention that others exist:

- multi-turn conversations
- system prompts
- stop reasons

Hold the afternoon topics until the group is comfortable with these basics.

**Afternoon, block 3: models and features.** Attendees often confuse the two overviews, so assign one exercise for each. In the Models overview, they compare Claude models by capability and cost. In the Features overview, they browse the full range of Claude capabilities and note which ones their own project might use.

**Afternoon, block 4: client SDKs and authentication.** Point each attendee to the SDK reference for their language. Then return to the morning's sign-in and set it beside the alternatives. The platform's Authentication documentation compares four methods: CLI sign-in, Workload Identity Federation, App Attest and API keys. Ask who plans to run code in CI or on a server with an identity provider, since Workload Identity Federation is the method to set up there, while CLI sign-in is recommended for local development.